**Q: Is there a menu toggle in Claude Code for resuming after a usage limit? A coworker has one and I can't find it.**

Yes. Run `/config` and look for **Continue automatically at usage limit**. That row controls the `autoContinueAtUsageLimit` key, which decides whether Claude Code waits after a claude.ai usage limit and continues the task once the limit resets. Changing the row saves the value to your user settings file, `~/.claude/settings.json`.

Claude Code hides the row while the key is set by managed settings or by the `--settings` flag. If it is missing for you, check whether your organization deploys a value or whether you launched Claude Code with `--settings` containing that key. The setting also needs Claude Code v2.1.234 or later, so check your version as well.